Looking up an existing Anthropic OpenTelemetry destination from Terraform needs only one input: the destination's ID, a string that begins with `tdst_`. No other value has to be supplied, and none can be set, because the remaining attributes are all read-only. The ID goes in the required `destination_id` argument of the `anthropic_telemetry_destination` data source in the `anthropics/anthropic` provider.

```hcl
destination_id = "tdst_..."
```